**Our router picks among Sonnet, Opus, Fable and Mythos models. For which ones should it switch on progress updates?**

All four families have supported versions, nine models in total:

| Family | Supported model IDs |
|---|---|
| Sonnet | `claude-sonnet-5-5`, `claude-sonnet-5-6` |
| Opus | `claude-opus-5-5`, `claude-opus-5-6` (Claude Opus 5.6) |
| Fable | `claude-fable-5`, `claude-fable-5-1`, `claude-fable-5-2` (Claude Fable 5.2) |
| Mythos | `claude-mythos-5-1`, `claude-mythos-5-2` |

Match on these exact IDs rather than on the family name. Progress updates are the short notes that Claude writes between tool calls, and the feature is in beta. When the router selects one of the nine for a Messages API request, have it set `thinking.display` to `"updates"` and attach the `thinking-display-updates-2026-08-18` beta.